After moving to a new laptop, a data engineer at a lab network signs in to Claude Code and finds that the notes Claude had kept about his project didn't come along. His Claude Enterprise organization runs with the HIPAA configuration applied, which places Claude Code (local mode) and Cowork (local mode), sessions on a member's own computer, under its Business Associate Agreement (BAA) with Anthropic.

Those notes are auto memory in Claude Code; the Cowork counterpart is project memory. Both are available under the HIPAA configuration, and both are covered by the BAA, so members can use them while processing protected health information. The memory isn't synced to the member's account, which is why signing in on another machine didn't bring it over. It stays on the member's computer until someone deletes it, so the old laptop still holds it unless someone has deleted it there.